# Recipe: build a trimmed, deferred browser toolset entry in Python

This recipe produces a `browser_toolset_20260801` entry for the Claude Messages API. The executor (the application's browser automation) supports console reads but lacks low-level pointer control and key holding, and the application defers the toolset's definition for tool search.

```python
DEFAULT_MEMBERS = [
    "navigate", "screenshot", "zoom",
    "left_click", "right_click", "middle_click", "double_click",
    "triple_click", "hover", "left_click_drag", "left_mouse_down",
    "left_mouse_up", "mouse_move", "scroll", "scroll_to",
    "type", "key", "hold_key", "wait",
    "read_page", "find", "get_page_text", "form_input",
    "new_tab", "list_tabs", "switch_tab", "close_tab",
]
withheld = {"left_mouse_down", "left_mouse_up", "hold_key"}

configs = {m: {"defer_loading": True} for m in DEFAULT_MEMBERS if m not in withheld}
configs.update({m: {"enabled": False} for m in withheld})
configs["read_console"] = {"enabled": True, "defer_loading": True}

browser_tool = {"type": "browser_toolset_20260801", "configs": configs}
```

**Deferral is all or nothing.** `defer_loading` must resolve to one value across every enabled member. With the defaults untouched and the four optional members disabled, that means setting it on all 27. Here three are withheld and one is added, so 25 members carry it.

**Log members need a reason.** `read_console` and `read_network` start disabled because some automation stacks can't supply the logs and because they bring Claude more page-controlled content. This executor supports the console and the task needs it; `read_network` stays off.

**Withheld members still need handling.** Disabling `hold_key` removes it from the definition Claude receives. That is no guarantee, on any supported model such as `claude-sonnet-5-5`, that Claude never names it, so the executor answers such a call with an error result.

**Other fields.** The entry also accepts `cache_control` and `allowed_callers` beside `type` and `configs`. The rules these fields share with the computer use toolset are the general client toolset rules.